**Anthropic's approach to GDPR and related privacy issues**

Anthropic, the company behind Claude, describes its approach to GDPR and related issues as holistic. GDPR is the General Data Protection Regulation, the European Union's data protection law. When Anthropic is asked about it, the company answers in terms broader than that one regulation.

The word "holistic" applies first to the subject matter. Anthropic treats data privacy and security together, as one area, rather than as two separate concerns.

Two inputs shape the approach, and Anthropic assesses them side by side:

- **Privacy laws and regulations worldwide.** The scope of the assessment is global, so it is not limited to GDPR or to a single region.
- **Customers' needs.** Anthropic weighs what its customers need together with the legal requirements.

Both inputs are considered within a particular setting, which is artificial intelligence and large language models. Anthropic calls this a unique context. Laws and customer needs are therefore assessed as they apply to AI and to large language models, not in the abstract.

Put in one sentence, Anthropic's position on GDPR is that it approaches privacy and security as a whole, assesses the world's privacy laws along with the needs of its customers, and does this with AI and large language models as the frame of reference.